# Troubleshooting: a deployment run has no session

**Symptom.** A run returned by `GET /v1/deployment_runs` (Claude API, Managed Agents, beta) shows `"session_id": null`.

**Meaning.** Session creation failed. Exactly one of `session_id` and `error` is non-null on any deployment run, so this run's `error` object is filled in. Read its `type` first, then its human-readable `message`.

**If the type is `session_rate_limited_error`:** rate limiting caused session creation to be rejected. The deployment's schedule keeps firing, and later runs may succeed, so look at the runs that followed.

**If the type is `session_creation_rejected_error`:** the session create request hit a validation error that is non-retryable. Use the `message` to find out what was rejected.

**If the type is `mcp_egress_blocked_error`:** the deployment's agent uses an MCP server whose host the environment's network policy blocks. Compare the agent's MCP server hosts with that policy.

**If the type is `self_hosted_resources_unsupported_error`:** the deployment configures resources, yet its environment is self-hosted and cannot mount them.

**If the type names something archived or disabled:** the prefix identifies the dependency.

- `environment_archived_error` points to the deployment's environment.
- `agent_archived_error` points to the deployment's agent.
- `vault_archived_error` points to a vault that the deployment references.
- `memory_store_archived_error` points to a memory store that the deployment references.
- `workspace_archived_error` points to the deployment's workspace.
- `organization_disabled_error` means that the deployment's organization is disabled.